Kenji deployed his podcast-analytics MCP server on a hosting platform. From the platform's built-in console, every sign-in response looks correct. On claude.ai, the connector still fails with "Couldn't reach the MCP server."

His test skips the layer that may be causing the trouble. A proxy or hosting platform in front of an MCP server can break OAuth discovery, the step in which Claude locates the authorization server before connecting. The layer can rename or drop the `WWW-Authenticate` header, or answer `403` on the `/.well-known/` paths before the request reaches the application.

Kenji should check the response at the deployed edge with `curl` from a public network, not with a tool that runs inside the platform:

```bash
curl -i https://your-server.example.com/.well-known/oauth-protected-resource
```

He looks for a `403` that his code didn't generate, and checks that `WWW-Authenticate` survives on his endpoint's `401` response.